**Q: I want to script against the Claude Security plugin's fix results. What fields are in the machine-readable output?**

Parse `patches.jsonl` in `<report dir>/patches/`. It holds one record per unit, a unit being the entry for one selected finding. Each record has these fifteen fields:

```
id, status, base, patch, note, claims, untested, tests_run,
reviewed_paths, attack_paths, attempts, confirmed, diffstat,
apply_check, decline_reason
```

The `base` field is the revision every patch applies to. The `id` field is the finding id, such as `F1`, and `status` is one of `patch_written`, `declined` or `skipped_stale`. The script `patch_artifacts.py` renders the file along with the patches, notes and index.